**Q: No EDR install record arrived for one Claude Desktop VM start. Does that mean the install didn't run?**

It doesn't mean that; a missing record proves nothing either way. Claude Desktop normally reports the result of installing an EDR (endpoint detection and response) sensor in Claude's virtual machine to your OpenTelemetry collector, but the record can fail to reach you. The app sends each batch once, and if your collector doesn't accept it, the batch is dropped instead of resent. A record can also be lost when the app quits. So the gap could hide a completed install just as well as a failed one, and you can't infer the outcome from the silence.